# How to get a one-hour prompt cache in Claude Code with an API key

When Claude Code is signed in with an API key or runs through a cloud provider, every request defaults to a five-minute prompt cache TTL (time to live, the idle gap a cached prefix survives). The same default applies on usage credits past a plan's limit. These steps raise it to one hour. The hour charges a higher rate for cache writes, so it pays off when sessions sit idle for longer than five minutes.

**1. Check the version.** The four controls below need Claude Code v2.1.242 or later.

**2. Set the main conversation.** Give the `promptCacheTtl` setting the value `1h`, or use its environment variable:

```bash
export CLAUDE_CODE_PROMPT_CACHE_TTL=1h
```

**3. Decide about the remaining requests.** Step 2 leaves requests outside the main conversation, such as subagents, on five minutes. That bucket has its own setting, `subagentPromptCacheTtl`, and its own variable:

```bash
export CLAUDE_CODE_SUBAGENT_PROMPT_CACHE_TTL=1h
```

All four controls accept exactly `5m` or `1h`. Claude Code ignores anything else, so a value like `60m` has no effect.

**4. Verify the result.** Run a short non-interactive request with JSON output:

```bash
claude -p "hello" --output-format json
```

Look at `usage.cache_creation` in the result. Tokens under `ephemeral_1h_input_tokens` were written with the one-hour TTL, and tokens under `ephemeral_5m_input_tokens` were written with the five-minute TTL. This check reports on the main conversation's cache writes.